Verification and re-check instructions are redundant on Claude Opus 5, which verifies its own work and catches and fixes its own mistakes without being told to. Four examples to remove from a prompt are "double-check your answer," "re-verify before responding," "include a final verification step for any non-trivial task," and "use a subagent to verify." Such lines compound with what the model already does. On Claude Opus 5 the outcome is over-verification, meaning extra checking that adds cost while the results do not improve.